**New to Claude Code: where are help, hooks, editor status and shortcuts?**

*First week here. I want to see what I can run, look at the hooks a teammate mentioned, check whether my editor is hooked up, and get at my keyboard shortcuts. Where do I look?*

Each of those has its own built-in command, typed at the start of a message inside a Claude Code session:

- `/help` shows help and the available commands.
- `/hooks` lets you view your hook configurations.
- `/ide` manages IDE integrations and shows their status, which covers your editor question.
- `/keybindings` opens your keyboard shortcuts file.

You can also type `/` by itself to see the commands available to you, then add letters to filter the list.